**Briefing: questions and answers on the MyBills AI plugin for Claude**

MyBills AI is a bill-checking plugin for India in the Claude marketplace. The answers below follow its marketplace listing.

*How many companies can it search?* The listing puts the figure at 300+ billers, meaning companies that issue bills, located all over India.

*What does a user have to supply?* First comes either some text or a file. The text is a bill type or a company name, such as Electricity, Water, Gas or Airtel Postpaid, and the file is a photo or PDF of the bill. After that, the user selects their company from a numbered list and sends the number shown on the bill.

*Does the user enter the amount owed?* No. According to the listing, the amount is never typed and never changed, and it always comes from the billing company. What the user sends is the number on the bill, not the sum to be paid.

*Whose bills are visible?* Only the user's own bills are. Sign-in is done with the user's own mobile number.

*Which tools does the plugin provide?* It has four, named `choose_option`, `clear_chat`, `open_agent` and `send_message`.

*What would a water bill lookup involve?* The user types Water or attaches the bill as a photo or PDF, picks the water company from the numbered list and sends the number on the bill. The amount that comes back is the company's figure.